**Decision guide: does Zapier for Customer Support fit, and how should it run?**

These questions help a support team check the Claude marketplace plugin Zapier for Customer Support against its own setup. The answers follow the plugin's listing at claude.com/marketplace/plugins/zapier-for-customer-support.

**1. Where do the team's tickets live?**
The listing names five products in which the plugin works the support queue: Front, Intercom, Help Scout, Freshdesk and Zendesk. A team using one of those five matches the listing's description.

**2. Where do bugs get filed?**
Escalating a bug means passing it from the support queue to the place where bugs are tracked. For this the plugin has three listed destinations, which are GitHub, GitLab and Shortcut.

**3. Does the team want help keeping watch on the queue?**
Two listed abilities apply here. The plugin can flag urgent tickets, and it can send a daily ticket digest.

**4. How does it connect?**
According to the listing, the plugin works through Zapier.

**5. One time, or for every ticket?**
There are two ways to run it, given in the listing as "once from a chat or as an automation for every new ticket."

- *Once from a chat* is a single run. It suits a person who has a particular job in mind at that moment, such as sending one reported bug to Shortcut.
- *As an automation* is the recurring option, and it covers every new ticket. It suits work that a team wants applied to each ticket that comes in.